**Q: Ran `claude mcp list`, got a line about my organization blocking servers on this computer. Where's that from?**

It comes from a switch in the Enterprise Admin Console named **Allow local MCP servers**. When that switch is off and you run `claude mcp list` on Claude Code v2.1.335 or later, Claude Code shows:

```
Your organization blocks MCP servers that run on this computer unless your admin allows them.
```

The message reflects an organization restriction on local MCP servers, meaning ones that run on your own machine. As its wording says, those servers are blocked unless your admin allows them, so take the request to whoever manages the Enterprise Admin Console.